**Lab exercise: predicting `usage` for cached Claude Messages API requests**

Three fields in the `usage` object show what prompt caching did: `input_tokens`, `cache_creation_input_tokens` (tokens written to the cache) and `cache_read_input_tokens` (tokens served from it). The token counts below are made up for practice.

**Setup.** A Python script sends instructions and a long legal agreement as two text blocks in `system`. Only the last block, the agreement, has a breakpoint, which caches the whole system message as a prefix and leaves the question uncached.

```python
import anthropic

client = anthropic.Anthropic()

response = client.messages.create(
    model="claude-opus-5-6",
    max_tokens=1024,
    system=[
        {"type": "text", "text": "You are an AI assistant tasked with analyzing legal documents."},
        {
            "type": "text",
            "text": "Here is the full text of a complex legal agreement: [agreement text]",
            "cache_control": {"type": "ephemeral"},
        },
    ],
    messages=[{"role": "user", "content": "Which clauses cover termination?"}],
)
print(response.usage.model_dump_json())
```

Assume that the system message totals 30,000 tokens and the question 12.

**Question 1.** What does the first call report? *Answer:* `input_tokens` is 12, the user message alone. `cache_creation_input_tokens` is 30,000, which covers the instructions as well as the agreement. `cache_read_input_tokens` is 0, because a first request has nothing to hit.

**Question 2.** A second call with a 15-token question follows within the cache lifetime. *Answer:* `input_tokens` is 15, `cache_creation_input_tokens` is 0, and `cache_read_input_tokens` is 30,000, the entire cached system message.

**Question 3.** A different request has no system prompt and a `tools` array of 4,000 tokens with `cache_control` on the last tool. Where do those tokens appear? *Answer:* The first request counts all 4,000 under `cache_creation_input_tokens`. Later requests inside the cache lifetime count them under `cache_read_input_tokens` instead.